The Claude SMB Tour, a set of free workshops Anthropic held for more than 1,000 small business owners and operators, attracted many people who teach others. Roughly one in five attendees was already a consultant or educator teaching other small businesses, and several owners had become one since, according to Lina Ochman, Anthropic's Head of U.S. SMB, in her September 2026 article "What 1,000 small business owners taught us about AI."